**Will Python variables survive from one request to the next with Claude's code execution tool?**

They can, depending on the tool version and how you use it. In the Claude Messages API the feature is called REPL state persistence: the Python interpreter state, such as variable bindings, carries over between requests. Version `code_execution_20260120` adds it to what `code_execution_20250825` offers, and `code_execution_20260521` has it as well. Two conditions matter. Persistence applies with programmatic tool calling, and it holds across requests that reuse the container, which you identify with the `container` body parameter. The tool entry looks like this:

```json
{ "type": "code_execution_20260120", "name": "code_execution" }
```